**Questions and answers: showing the right skills for a role, with help from Claude**

*How can I tell how AI is used in a job I want?*
Open the job explorer in the Anthropic Economic Index, which covers AI adoption in hundreds of occupations. It reveals whether people in your target role augment their work, treating AI as a thinking partner, or automate tasks, handing routine work over entirely.

*Why does that difference matter?*
It points to which skills to build. In the view of Claude Academy's career planning guide, technical fluency in managing AI systems is what automation-focused work demands, while strong judgment and creative direction are what augmentation-heavy roles require.

*Where do I record evidence of the skills I already have?*
Claude can create a Skills Portfolio Log, an Excel workbook of completed work. One tab can inventory your skills, each with a proficiency level and proof points. Others can hold a project log with metrics, quantified achievements, a learning log, and STAR stories, meaning behavioral interview stories mapped to competencies such as problem solving or initiative.

*I'm applying to several kinds of roles. Can the same log serve all of them?*
Yes. Claude can read the portfolio log and show how to adapt your resume for each type of job, such as product management, design and research, including what to emphasize in each version. A suitable prompt is:

> Using my portfolio log, show me how to adapt my resume for PM, design, and research roles—what should I emphasize for each?